A slow policy service doesn't hold a governed Claude request indefinitely. A Claude Enterprise organization's AI security server has 5 seconds to deliver its allow or deny verdict unless the organization has configured another value. Missing the deadline is treated like being unreachable or returning an error: the request is either blocked or let through uninspected, as the organization has chosen. Inference hooks name the deadline the verdict timeout and the choice the failure handling setting.